**Softr connector: databases**

The Softr connector, which links Claude to a workspace in the AI app builder Softr, covers database work in three ways. Claude can create tables along with the fields that match a project. It can structure records and import them. It can also browse data sources, specifically those that the user has already connected.